A cleanup report by operations engineer Olivia Nel should show how many bytes of notes were removed from a memory store last month. The total comes out empty, because every removal record she reads has no size.

She is reading the wrong version. In the Claude API's beta List Memory Versions results, a version whose `operation` is `deleted` has `content`, `content_size_bytes` and `content_sha256` all set to `null`. The deleted content's size and hash are recorded on the preceding version, while that version is retained.

So Olivia takes the `memory_id` of each deletion, lists that memory's versions with the `memory_id` query parameter, and reads `content_size_bytes` and `content_sha256` from the version before the deletion. Results come newest first, so it follows the `deleted` entry. Her report also handles the case where the preceding version is no longer retained.